Six regional subsidiaries of a furniture maker each run their own job to pull Claude records, each with its own key. When headquarters launches a heavy import, all six get throttled, and one engineer proposes issuing more keys and splitting the work across different URLs.

Neither change helps. Claude Platform's Compliance API allows 600 requests per minute for each parent organization, the organization to which the others are linked. That limit is a single budget. Compliance Access Keys and the Admin API keys of all linked organizations draw on it, and so does every `/v1/compliance/*` endpoint. A new key or a different endpoint spends from the same 600, which is why the import at headquarters leaves less for the subsidiaries.

The jobs have to stay within 600 requests per minute in total. If the integration needs a higher limit, the company asks its Anthropic representative.